Implementers who need the technical definition of MCP Apps, the interactive UI extension of the Model Context Protocol (MCP), can find it on GitHub next to the extension's source code and examples. Inside the `modelcontextprotocol/ext-apps` repository, the `specification` directory has a folder named `2026-01-26` that holds the document. That document is the MCP Apps specification, readable at https://github.com/modelcontextprotocol/ext-apps/blob/main/specification/2026-01-26/apps.mdx.